Every new hire on Olek's team edits a config file to tell their code-search server which repositories to work on. Olek wonders whether the Model Context Protocol (MCP) server could ask the connected client for that list instead.

MCP defines such a request: `roots/list`, typed as `ListRootsRequest`. It travels from the server to the client and asks for a list of root URIs. Roots let servers ask for specific directories or files to operate on, and a common example is a set of repositories or directories.

```json
{
  "id": "list-roots-example",
  "method": "roots/list"
}
```

Olek should know one thing before building on it: `roots/list` is deprecated as of protocol version 2026-07-28 (SEP-2577). It remains in the specification for at least twelve months.